# How to Organize Local Sessions in the Claude Desktop Code Tab

Code is the part of Claude Desktop that runs Claude Code sessions. The steps below rely on features from three July 2026 releases, so check your version against each one.

1. **Bring in work from the terminal.** If you have used the Claude Code CLI (the command-line tool) on this computer, choose the Troubleshooting option that imports those sessions into the session list. It arrived in v1.20186.0 (2026-07-09).

2. **Write a specific first message.** In v1.19367.0 (2026-07-07), local Code sessions began to get descriptive branch names derived from the first message, replacing the random adjective-noun names. An opening message that states the job gives the app good material for the name.

3. **Set a comfortable reading width.** That same release made the default transcript and composer column narrower. If you had already picked a width in Settings → Appearance, the update preserved it.

4. **Pin the artifacts you return to.** Version 1.21459.0 (2026-07-14) added pinning from either the artifact gallery or the artifact viewer. Filter the gallery to pinned artifacts to see only those.

5. **Clear away finished sessions.** Open the command palette with `⌘K`, or with `Ctrl+K` on Windows and Linux, then archive or delete the coding session you are in. This came with v1.19367.0 and also works on the current chat, project, or task.